The Collaborator tag in the Zoom Tasks API covers a task's collaborators through three operations, as inventoried by the partner-built Zoom plugin in Anthropic's knowledge-work-plugins repository. GET retrieves the collaborators of a task, POST adds collaborators to it, and DELETE removes one collaborator identified by `{userId}`. The first operation ID has only its initial letter capitalized:

```
GET    /tasks/items/{taskId}/collaborators            Getcollaboratorsofatask
POST   /tasks/items/{taskId}/collaborators            addTasksCollaborators
DELETE /tasks/items/{taskId}/collaborators/{userId}   removeTaskCollaborator
```